**Compacting at 150,000 input tokens with a custom prompt**

To make the Claude API summarize a computer use conversation at 150,000 input tokens with a developer-written prompt (stored here in `COMPACT_PROMPT`), Anthropic's article "Best practices for computer and browser use with Claude", dated May 13, 2026, uses this call:

```python
response = client.beta.messages.create(
    model="claude-opus-4-7",
    max_tokens=16000,
    betas=["compact-2026-01-12", "computer-use-2025-11-24"],
    context_management={
        "edits": [
            {
                "type": "compact_20260112",
                "trigger": {"type": "input_tokens", "value": 150_000},
                "instructions": COMPACT_PROMPT,
            }
        ]
    },
    messages=[...],
    tools=[...],
)
```

Leaving out `trigger` and `instructions` gives the minimal form with API defaults. Both forms enable the beta autocompaction feature through the `compact_20260112` edit.